**Interview, focus group or survey: choosing a format in august**

The august connector gives a Claude user three formats for questioning digital twins, which august builds from a company's data to answer as its users would. Twins can be interviewed one-on-one, gathered into a full focus group, or surveyed as a whole segment, and each format runs directly in Claude.

**Choose an interview when the question is for one person.** Three of august's suggested prompts take this form. One looks at a near cancellation: "Ask a power user what almost made them cancel last month". Another asks about a first impression: "How would a skeptical new signup describe what we do after five minutes?". The third turns to a support role: "Ask my support lead’s twin what is eating their week".

**Choose a focus group when you want a group's reaction to something.** Five tools in the connector carry focus group names:
- `create_focus_group`
- `add_focus_group_stimuli`
- `end_focus_group`
- `get_focus_group_results`
- `list_focus_groups`

**Choose a survey when the question should reach an entire segment.** Surveys have the largest set of tools in the connector, seven in all:
- `design_survey`
- `create_survey`
- `get_survey`
- `get_survey_progress`
- `get_survey_results`
- `cancel_survey`
- `list_surveys`

The two tool sets differ in a few names. Only surveys have a design tool and a progress tool, and only focus groups have a tool for adding stimuli. The focus group set includes an end tool, while the survey set includes a cancel tool.